`{workdir}/skills/<name>/` is where each skill attached to an agent lands in a Claude Managed Agents self-hosted sandbox, with `{workdir}` being the worker's working directory. The download completes before tool calls begin, and the SDK's `AgentToolContext` performs it when given `client` and `session_id`. Both the `ant` CLI and the SDK mark the downloaded files executable automatically. Anyone who writes their own skills download has to set those permissions themselves.